If routing fails for a Claude Enterprise MCP tunnel, a request still can't be delivered to a proxy belonging to a different customer. Likewise, Anthropic's content delivery network (CDN), or any system that only relays or logs traffic between Anthropic and the organization's proxy, can't see request contents or credentials on that stretch. Both protections come from the tunnel's TLS session. Its coverage stops at that one hop, so the app-to-Anthropic and proxy-to-server hops fall outside it.